`used_usd`, `limit_usd`, and `period`, part of `rate_limits.spend_limit` in Claude Code's status line JSON, update on their own schedule. Claude Code fetches them from the Claude apps gateway in a separate request, about every five minutes while you send requests. `used_percentage` comes with every response, so the dollar amounts can be about five minutes older than it, and the two may disagree briefly. The three fields need v2.1.284 or later on both Claude Code and the gateway.